A user of Claude Desktop on 3P who has a question about their organization can get an answer from Claude based on the connectors that the user has switched on. People who know the project of the same name in claude.ai will recognize the behavior, since the desktop project answers in the same way. That project is called Ask your org.